A user who wants time boundaries to apply in Claude Mobile sets them up in Claude on the web or in Claude Desktop. Those are the two places for configuration, and the result covers three surfaces: web, desktop, and mobile. This is how Claude's break reminders and quiet hours work, the optional beta controls on Free, Pro, Max, and Ultra that nudge after a daily amount of use or add friction during chosen windows.